A user who wants every contract checked for unlimited liability, or who wants payment terms given priority each time, can make that a standing rule in Claude instead of repeating it in each prompt. The rule is written as a plain sentence, such as "prioritize payment terms in your analysis" or "always flag unlimited liability clauses." It goes into the instructions of a Claude Project, and Claude follows it in that project's chats.